**Getting an inner field before its parent object is finished**

A `word_count` number that sits inside a `meta` object, next to a `review` string, reaches the application late under the Claude API's default tool streaming. The API buffers by top-level key, so the number waits until all of `meta` has been generated and validated. It might show up far sooner when that validation is switched off and chunks flow as Claude writes them, at the cost of the application having to handle malformed JSON. That mode is fine-grained tool calling, enabled with `eager_input_streaming` on the tool.